The `/usage` command in Claude Code shows how much of a developer's usage consists of cached reads, meaning context re-read from cache.

```
/usage
```

Anthropic recommends protecting that number with three habits. Choose the model when the session starts instead of switching partway through. Compact the session before stepping away rather than after returning. Developers on an API key or cloud provider should also set the one-hour cache lifetime for long sessions.